Planning a move to AWS, the lead developer of a furniture-assembly guide generator pads the schedule by two weeks. She fears that the agent, which runs CAD export scripts on the company's own machines, will be limited to fewer models there or sit at an earlier release stage.

The listed availability removes that worry. Her machines run prebuilt self-hosted workers for Claude Managed Agents: `ant` CLI or SDK workers that claim queued sessions and execute their tool calls. Claude Platform on AWS and the Claude API share one availability entry for the Managed Agents API, with status Beta and coverage of all models. An agent on `claude-opus-5-6` or `claude-sonnet-4-6` has the same listed support on either platform.

She does not need to pick a new model for availability reasons. The feature remains beta after the move, and the `managed-agents-2026-04-01` beta header is still required.